You need an issuer URL to connect Idira Secure Workload Access (SWA) to the Claude API through Workload Identity Federation, and it is the trust domain's discovery URL minus the `/.well-known/openid-configuration` suffix. To look up the discovery URL, call `https://<tenant>.secretsmgr.cyberark.cloud/api/swa/trust-domains/<trust-domain>` on the Secrets Manager API with two headers, where `$TOKEN` holds a Secrets Manager access token:

```bash
-H "Authorization: Token token=\"$TOKEN\"" \
-H "Accept: application/x.secretsmgr.v2+json"
```

The value to trim comes back under `jwt.discovery_endpoints.oidc_discovery_url`.